Every Monday, Greg at a hotel chain compares the HR list with Claude's member list and adds or removes people by hand. The company is on a Claude Enterprise plan and already signs in with OneLogin.

SCIM provisioning replaces that chore by letting OneLogin create, update and delete users in Claude. It is available on Enterprise plans and eligible Console organizations only, not on Team plans. In the Claude app in OneLogin, Greg does this:

1. Open the **Provisioning** tab and turn on **Enable provisioning**.
2. Enter the SCIM Base URL and Bearer Token from the WorkOS setup flow in the Claude organization's settings.
3. Enable **Create user**, **Delete user** and **Update user**.
4. In **Entitlements**, map the email attribute to the same OneLogin field used for SAML.
5. Click "Save".

Step 4 is critical, since SAML and SCIM must send the same email value.